`artifactsEmbeddedVideosEnabled` controls the videos that Claude Desktop v20.3155.1 (2026-12-24) added to artifacts such as slide decks in third-party (3P) deployments. The videos come from YouTube, Vimeo, Loom, and Google Drive, and they load straight from each site. Setting the key to `false` turns them off. They are also off under HIPAA, off with `disableNonessentialServices`, and off by default in Claude for Government.